A document-processing agent handles multi-part requests with Claude Opus 5.6. After each `stop_reason: "refusal"`, it sends Anthropic's suggested note, a `user` message saying that a safety classifier stopped the response and that the model should assume the stop was right. The developer notices two things: harmless parts of the request sometimes stay undone, and later turns are sometimes refused again.

Both effects are known. In Anthropic's testing, the note made Claude Opus 5.6 argue with a refusal less often, and it also made the model more likely to leave other parts of the stopped request unfinished. The application should check which parts were completed after a stop.

The note also doesn't prevent repeat refusals. As long as the conversation keeps the refused request, it can be refused again until you reset its context. When refusals recur, the agent should reset the context so that the refused request is no longer carried along.